Plotting a chart from uploaded data, or running a long calculation step by step, means actually executing code. On the Claude API, Claude can do that work itself without the conversation moving elsewhere: it writes and edits files, runs system commands, and executes Python or Bash in an isolated, secure container. The feature that provides this is the code execution tool. Data in its container may be kept for as long as 30 days, and the tool does not qualify for zero data retention (ZDR).